**Getting Code work ready for a move to another computer**

If you use Code in Claude Desktop with Claude for Government, two jobs come with a move. First, before importing, copy the folders you work in to the same place on the new computer, open each in Code, and select **Trust workspace**. Second, while you still have the old computer, save needed files from any session begun with no folder chosen, since those sessions stay behind. Both jobs exist because the export zip file carries only session history, archived sessions included, for the date range you pick.